**Q: First time writing a review prompt, sorry if this is basic. How should it open so that Claude Sonnet 5 doesn't keep the small or unsure stuff to itself?**

Open by naming exactly those two categories and ruling out filtering. The recommended coverage prompt for code review on Claude Sonnet 5 starts like this:

```text
Report every issue you find, including ones you are uncertain about or consider low-severity. Do not filter for importance or confidence at this stage - a separate verification step will do that.
```

The first sentence asks for uncertain and low-severity findings explicitly. The second tells the model that filtering belongs to another step. This matters because Claude Sonnet 5 might follow conservative instructions faithfully and withhold bugs it found but judged below the stated bar.